**Q: How does an investment firm know when to expand a Claude workflow, or swap in a newer model?**

Evals answer both questions in Anthropic's guide "The AI investment firm." An eval is a test of how well the work gets done, and the guide recommends building its test set from the team's real work. According to the guide, evals show when a process is ready for the next stage, and they also show when a new model can take over.

The guide's last step for getting started repeats the point: "Move up a stage when the evals say so." After that, the firm picks the next process.